An interactive overlay on a Zoom user's camera, controlled from the sidebar app, can be made from the app's own home URL rendered off-screen. It may fill the whole virtual camera frame, or a smaller region: starting at 67% of the frame height (`rtHeight`) and spanning 33% of it covers the bottom third. For this purpose the Zoom plugin's camera mode guide, in Anthropic's knowledge-work-plugins repository, recommends the Zoom Apps SDK method `drawWebView`.

```javascript
await zoomSdk.drawWebView({
  x: 0, y: rtHeight * 0.67,
  width: rtWidth, height: rtHeight * 0.33,
  zIndex: 2
});
```